**Q: I've confirmed the answers don't appear in my task prompts. My hunch is that an agent could still find them elsewhere, like in git history. Is that worth checking?**

It is. The audit checklist in Anthropic's eval-audit-and-sweep skill treats this as distinct from label leakage in the task text: expected answers must not be anywhere the model under test can read them. It lists a file in the agent's sandbox, a repo the agent has checked out, commit history left over from task construction, and a grader prompt the agent can see. The web counts too if the agent has a web-search tool, unless finding the answer there is the point of the task.